`xlsx-author` is a skill included in KYC Screener, a know-your-customer plugin on the Claude marketplace. It produces a .xlsx spreadsheet file on disk instead of driving a live Excel workbook, a way of working that the plugin's listing describes as headless. The skill is intended for managed-agent sessions in which no Office app is open.